**Q: The self-hosted Claude Managed Agents server only connects to a short list of hosts, so the agent's shell commands are limited to those too, yes?**

That's a mistaken inference: the list describes the server alone. Shell and file tools run on workers, the separate programs that take work from the server. A worker can reach whatever its container, VM, or other sandbox is allowed to reach, and you decide that. Each command an agent runs through the worker gets exactly the same access. If the sandbox has open internet access, so do the agent's commands. To limit what they can contact, restrict the network access of the sandbox that the worker runs in.